**Q: My Claude Code mod reads a file, changes it and writes it back, and I worry something else could edit it in between. Same worry with stored keys. Is there protection?**

Use compare-and-set, which means acting only if the thing is still at the version you read. Claude Code 2.1.333 (November 30, 2026) added it for mods in two places.

For files, `$.fs.stat` returns a `version`, and `$.fs.write` and `$.fs.remove` accept `ifVersion`. Take the `version` from the stat call and pass it as `ifVersion` when writing or removing.

For `$.store`, read a key with its version, then call `set` or `delete` with `ifVersion`. The call acts only while the key stands at that version.